**Q: New admin here. How do I turn on a maximum login length for our Claude Enterprise org?**

You enable Shortened session length, which makes users sign in again after a set period:

1. Log in to your Enterprise organization as an Owner, a Primary Owner, or a member with a custom role that has Identity & Access set to "Can manage."
2. Find the Security section.
3. Click "Enable" next to Shortened session length and pick 1 day, 7 days, 14 days, or 28 days from the dropdown.
4. Click "Enable" to confirm.

Be aware that existing sessions older than the duration you pick expire immediately, and those users are directed to sign in again.